An IT administrator, Hannah, is listing which credentials a developer's testing tool keeps and which of them stay out of its configuration files. The tool is the MCP Inspector (v2), which connects to MCP servers and holds real credentials while doing so.

The Inspector stores these values as secrets, outside `mcp.json`, `client.json` and `oauth.json`:

- acquired OAuth access, refresh and ID tokens, subject to the `MCP_INSPECTOR_PERSIST_TOKENS` setting;
- identity provider (IdP) session tokens from enterprise-managed authorization;
- each server's OAuth client secret, and the enterprise IdP client secret;
- dynamically registered client secrets, along with their registration access tokens;
- the `env:` values of each stdio server, meaning a server that the Inspector starts as a process.

Hannah should record `headers` separately. They are not secrets and are saved in `mcp.json` exactly as written, even when they carry a credential.